Whether Claude might need a set of `tool_reference` blocks decides how to repair an async call's closing late result in the Claude Messages API. If it won't, remove them and fill an emptied `content` with a brief note on how the call ended. If it might, deletion would hide them from Claude, so make just that call ordinary: one final result, blocks only. The same choice applies to a progress update. Other async calls and the wait tool's entry in `tools` are unaffected. Both paths fix the 400 error ``a `tool_result` that holds a `tool_reference` block``.